**Is it safe to commit my MCP Inspector `mcp.json` to our team repo? I'm worried about tokens ending up in git.**

Mostly, with one exception to check first. The MCP Inspector keeps credentials out of `mcp.json`, `client.json` and `oauth.json` and writes them to a separate secret store, so committing, syncing or sharing those three files does not leak them.

The exception is `headers`. The Inspector saves a server's headers in `mcp.json` exactly as you wrote them and never moves them to the store. If one of your headers carries a credential, that credential is in the file and would go into git with it. Read through every `headers` object in `mcp.json` before you commit.